Nadia is a cell biologist who has just received sequencing data from her single cell experiment. She usually waits for a colleague who writes code to run the analysis, and she would like to handle it herself. The 10x Genomics integration for Claude fits her case. It lets researchers create and manage single cell genomics analysis workflows in conversation, so single cell and spatial analysis becomes a matter of telling Claude what needs to run. Biologists like Nadia can analyze their own sequencing data with it, and the core lab down the hall can use the same integration for batch processing. To start, she installs the 10x Genomics desktop extension in the Claude Desktop App and authenticates with her 10x Cloud Analysis account.